The Claude for Financial Advisors disclosure carries the heading "For Financial Professional Use Only". In it, Anthropic says it provides the plugin as an AI-powered technology service to assist financial professionals with research, analysis, information retrieval, issue identification, and the preparation of drafts, summaries, presentations and other work product. The disclosure adds that the plugin is intended only for appropriately licensed, registered, authorized or approved firms and financial professionals.